**Pull request comments: adding evaluations for an Agent Skill**

*The change adds one evaluation for `pdf-processing`, an Agent Skill (instructions that Claude loads from `SKILL.md` when relevant).*

```json
{
  "skills": ["pdf-processing"],
  "query": "Extract all text from this PDF file and save it to output.txt",
  "files": ["test-files/document.pdf"],
  "expected_behavior": [
    "Extracts text content from all pages in the document without missing any pages"
  ]
}
```

**Shape.** This matches the data-driven format in Anthropic's example: `skills` lists the Skills involved, `query` holds the task, `files` names the inputs, and `expected_behavior` is an array of statements that serves as a simple testing rubric.

**Rubric.** One statement is thin. Please add that the PDF is read with an appropriate library or command-line tool, and that the text is saved to `output.txt` in a clear, readable format.

**Count and origin.** Evaluation-driven development calls for three scenarios, and they should test gaps you found first by running Claude on representative tasks with no Skill and recording specific failures or missing context. Can you attach those notes?

**Baseline.** Measure Claude's performance without the Skill next. After that, write just enough instructions to close the gaps and pass, then rerun, compare with the baseline and refine.

**Runner.** Your description says the platform will execute this file. No built-in way to run these evaluations currently exists, so we can build our own system. It deserves the effort, since evaluations are our source of truth on whether the Skill is effective.